**Tracking what happens during a Zoom co-browsing session**

Nine event names are relevant to code that follows a Zoom co-browsing session. Four carry the session prefix: `session_started`, `session_ended`, `session_error` and `session_reconnecting`. Two refer to the agent, namely `agent_joined` and `agent_left`. Another pair, `remote_assist_started` and `remote_assist_stopped`, relates to remote assist, the feature that lets an agent scroll the customer's page. The last is `pincode_updated`. All nine are Zoom Cobrowse SDK session events as listed in the `zoom-cobrowse-sdk` skill of the partner-built Zoom plugin (anthropics/knowledge-work-plugins on GitHub).